**A teammate says `data_retention_exemption` and `human_review_exemption` are basically the same switch in Enterprise Frontier Safeguards. True?**

They are two separate features that unlock different things. Both appear under `programs.efs.features` on a customer's user profile, the part that says what the customer's Enterprise Frontier Safeguards (EFS) approval covers.

`data_retention_exemption` is about models: it lets the customer's traffic use models that normally require data retention. `human_review_exemption` is about workspaces: it lets the customer's traffic use a workspace that has Anthropic Human Review turned off.

Each one has its own `status` of `active` or `inactive`, so check the one that matches what the traffic needs. Retrieve the profile with `GET /v1/user_profiles/{id}` to read them.